An HR systems developer is building an org chart from the sales teams set up in Zoom. His prototype can show team names, but he can't find a way to show who manages each team or who hasn't been placed yet.

The cause is visible in the Zoom plugin's classic OAuth scope reference (`classic-scopes.md`, anthropics/knowledge-work-plugins). His app uses `iq_team:read`, a Zoom IQ scope (a named permission) described as "Get team info in User level", and its only APIs are List Account Teams and the deprecated version of that call. The admin scope `iq_team:read:admin`, described as "Get team info", lists those two and adds four more: Get Team Detail, List Team Managers, List Team Members and List Unassigned Team Users.

For the org chart he requests `iq_team:read:admin`, then uses List Team Managers for leaders and List Unassigned Team Users for people without a team.